A freelance developer, Kofi, has been hired to move a client's feature switches off Eppo and onto Spotify Confidence. He has the Confidence plugin in Claude Code and only needs to know what to type to get started.

In the Confidence plugin, migrations run through slash commands, which are instructions typed with a leading slash. There is one for each platform that the plugin's migration skills cover:

```
/confidence:migrate-posthog
/confidence:migrate-statsig
/confidence:migrate-eppo
/confidence:migrate-optimizely
```

Kofi's client is on Eppo, so he runs `/confidence:migrate-eppo`. For a later client on PostHog, Statsig or Optimizely, he would pick the matching command from the list. Whichever one he uses, the migration plans the feature flags first, plans code changes second and executes third, which lets him review each step before committing.